Someone who is not a member of a company's Claude organization can still be subject to that company's block on labeled content. The deciding condition is using the Microsoft 365 connector with an account from the company's Microsoft tenant: all such users are covered once an Owner has enabled the setting. This tenant-wide scope belongs to Claude's sensitivity label blocking, the best-effort feature that filters files and email by Microsoft Purview label.